**Setup component: compliant certificates by default**

The setup component of MCP tunnels on Claude Platform (research preview) ships as the `setup` binary in the `mcp-proxy` image. It generates the tunnel's certificate authority (CA) certificate and server certificate automatically, and what it produces already complies with the certificate requirements. A team relying on it has no extensions, key sizes or names to verify. Those rules apply only to certificates that a team issues through its own public key infrastructure (PKI).